**Console or Admin API for EFS storage on S3?**

*Experienced platform engineer here. When is the Admin API worth it for customer-owned storage, and what does it cover?*

It pays off when you want a scripted setup or have many workspaces to manage. For customer-owned storage in Enterprise Frontier Safeguards (EFS, beta), which keeps a workspace's Sealed Safety Data in your own bucket, the Admin API lets you register an Amazon S3 bucket, check it, and attach it.

That covers most steps, with one exception: the setup file still has to come from the Claude Console, where an Organization Admin gets it. Plan for that Console visit even if everything else runs from a script.